Retries mean an endpoint can receive the same Claude Managed Agents webhook event more than once, and a handler that acts on every arrival could notify a user twice about one idle session. Spotting a repeat requires a value that stays fixed from one attempt to the next. The envelope has one: an identifier such as `whe_9d5c1f7e...`, assigned per event rather than per delivery and repeated unchanged on each retry. A handler stores the ones it has seen and skips matches. That value is the payload's top-level `id`.